**Could someone paste a working curl command? I just want to create a group named Engineering in our Claude Enterprise tenant from my terminal.**

This command calls the Claude API's beta Create RBAC Group endpoint:

```bash
curl https://api.anthropic.com/v1/organizations/rbac_groups \
    -H 'Content-Type: application/json' \
    -H 'anthropic-version: 2026-10-21' \
    -H "Authorization: Bearer $ANTHROPIC_API_KEY" \
    -d '{"name": "Engineering"}'
```

Authentication uses a Bearer token in the `Authorization` header, read here from the `ANTHROPIC_API_KEY` environment variable, so set that first. The JSON body needs only `name`, from 1 to 255 characters. Names aren't uniqueness-enforced, which means running the command twice can produce two groups named Engineering. The RBAC Groups API is available to Claude Enterprise organizations only.